A plugin that lives alongside other code in a bigger GitHub repository can be listed in Anthropic's directory without moving it to a repository of its own. The directory reads and scans only the folder it is pointed at. A developer points it there while submitting through the developer portal at claude.ai/directory/manage, by giving the plugin's folder as the plugin path.